**Why Claude for Desktop may show no MCP interface elements**

Claude for Desktop keeps its Model Context Protocol (MCP) interface elements out of view until one or more servers are set up correctly. An installation with no properly configured server therefore shows none of them. To make them appear, a working server entry has to be added to the app's configuration file, `claude_desktop_config.json`, where servers belong under the `mcpServers` key.